A developer at an online retailer runs the service that screens staff prompts to Claude. When it is overloaded, it answers with a 503, on the assumption that the sender will try again a moment later. No second attempt ever shows up in the logs.

This service is an AI security server for Inference hooks, the Claude Enterprise-only feature where Anthropic requests an allow or deny verdict over HTTPS. Anthropic retries in one case only: the connection attempt itself failed. It then waits 100ms and tries exactly once more. Once the server has responded, even with a 503, the exchange is never retried, and a non-200 status counts as a webhook failure.

The single retry gets no fresh clock, because it shares the original timeout budget. It also repeats the same `webhook-id` header and the same signature, so the server can deduplicate its verdict records on `webhook-id`.